**Update Bundle Repositories stops short of unlisted access**

Update Bundle Repositories, a request in the beta Claude Tag API (Claude Enterprise organizations only), edits a Bundle's write access and read-only repository lists. Emptying both lists leaves four grants in place that reads never show: access to a personal account's repositories, access through a GitHub Enterprise host that uses a port other than 443 or is set up twice, access to a disconnected GitHub organization, and access to a repository the GitHub App stopped reaching. Change these in claude.ai. One exception exists: adding `owner/*` drops access to repositories that the GitHub App stopped reaching in that GitHub organization.